**I'm trying to understand my usage. When Claude swaps from Opus 5.6 to another model after a block, is the second model's answer included, or billed on top?**

It's billed separately. If you're opted into automatic model switching, where Claude re-runs a blocked Claude Opus 5.6, Opus 5.5, or Opus 5 request on a less capable model, the fallback response carries its own charge at the rates of the model that responds. A cybersecurity request that moves from Opus 5.6 to Claude Opus 4.8, for example, has its fallback answer charged at Opus 4.8 rates. Anthropic also provides a credit to compensate for the cache miss of the fallback request.